Priyanka runs marketing for a furniture retailer, and her company recently moved everyone onto a Claude Team plan. On Monday she worked out a campaign brief with Claude, and out of habit she pasted the whole exchange into a separate notes file, assuming it would vanish once she closed the browser.

That copying is unnecessary for finding the brief again. On Claude Team and Enterprise plans, Anthropic maintains prompts and conversations in the product precisely so that users can see their conversation history there. Priyanka's Monday prompts and Claude's replies remain part of that history, and she can look back at them in the product later in the week. If she later wants an old exchange gone from view, she can delete the chat, which removes it from her visible history, although Anthropic also retains data in its backend systems.